Remediation in Anthropic's audit-support skill, from the finance plugin, has five elements for each identified control deficiency. Root cause analysis asks why the control failed: a design gap, execution failure, staffing, training or a system issue. The remediation plan names specific actions, such as redesign, additional training, system enhancement or added review. The timeline gives a target date for completion. The owner is the person responsible for implementing the remediation. Validation states how and when the remediated control will be re-tested to confirm effectiveness.